The Nakama's coordinator is the sixth agent in the fleet that Shahboz Ibragimov of Anthropic's Japan team runs on Claude Managed Agents, and it acts as the fleet's operations manager. Between runs it updates the agents' instructions and the shared knowledge base. According to his October 2026 article, it checks the Nakama's Slack channel every 15 minutes or so for change requests written in plain language and makes the updates. Only Ibragimov can post requests to change the agents' instructions and system prompts.